To branch off a Claude Code worktree session without disturbing the worktree it was using, fork the session when you resume. The original's separate git checkout stays exactly as it was. Your new session opens wherever you ran the `claude` command, so the launch directory determines its location rather than the earlier session's worktree. The flag that produces this behavior is `--fork-session`.